**Our alert lumps 401 and 403 together as "auth failed". Worth splitting?**

Split them, since the Claude Compliance API fixes differ. A 401 Unauthorized says the key is not recognized, has been deactivated, or has expired. Re-enable it or replace it, then resend. A 403 Forbidden points to a missing scope (a permission the key carries, such as `read:org_audit`) or the wrong key type, so create a key with that scope or use the right type, then resend. Give deletes a separate note in the alert: a 403 on a project or file delete can instead be a delete refused by organization settings. Neither status should be retried before its cause is fixed.